Hikers use a trail-conditions app that has Claude read park service bulletins. A pull request changes one string to get leaner page content, and the reviewer asks whether anything besides token use changes.

The string is the version of the web fetch tool, Claude's tool for retrieving webpages and PDFs in the Messages API, and data handling does change with it. The tool is eligible for zero data retention (ZDR), with restrictions applying to Covered Models. However, `web_fetch_20260209` and later versions are not eligible for Legacy ZDR or EFS ZDR by default. The cause is dynamic filtering, in which Claude (4.6 and later models, and Claude Mythos Preview) can write and run code to filter fetched content before it reaches the context window.

The basic `web_fetch_20250910` has no dynamic filtering. On a newer version, setting `"allowed_callers": ["direct"]` on the tool turns dynamic filtering off.